### `"first-wins"` for `parentSettingsBehavior`

`"first-wins"` is one of the two values of the Claude Code managed setting `parentSettingsBehavior`, the other being `"merge"`. Under `"first-wins"`, Claude Code can ignore the managed settings supplied by an embedding host, such as the Agent SDK or an IDE extension, when an admin source supplies the policy. It is the default value, with one exception: in a Claude Desktop Code tab session where a gateway's `code` settings apply, the default is `"merge"` instead.